During a code review, Wen asks a simple question about a bookstore's new assistants: could a chat request, or one of the model's tool calls, name which customer or staff member it is acting for?

The verify step of `/scaffold-commerce-agent`, a command in Anthropic's commerce-builder plugin, checks for this by grepping the shell, the service or console code wrapped around the agent. After session start, requests must carry the session id alone. No request field or tool argument may name a user, merchant, or operator. This is rule 10 of the commerce-trust-safety skill. In a service, the identity is instead passed to `SessionStore.start` when the session begins.

The bookstore scaffolded both a shopping agent and a merchant agent, so the verification checks are repeated per agent: linting, the fake-client message, the real-client turn, and this grep.